A veterinary supplier's catalogue assistant keeps giving Claude passages about dog food when customers ask about horse bedding. Noor, the developer on call, has treated the lookup as a black box and doesn't know where to look.

Understanding the retrieval-augmented generation (RAG) process and the math behind it helps a developer work effectively with vector databases and debug a system that isn't returning the expected results. Noor can follow the flow of chunking, embedding, storing, embedding the query, searching and prompting, with three concepts in mind. Normalization scales each embedding, a numerical representation of text, to a magnitude of 1.0. Cosine similarity runs from -1 to 1, and values close to 1 mean very similar. Cosine distance equals 1 - cosine similarity, so values close to 0 mean high similarity. She can also confirm that queries use the same embedding model as the chunks.